While testing a dozen tools on a Python MCP server for a property-management firm, Ingrid keeps a paper list of which calls she has already tried. After a coffee break she can't remember whether she ran the rent-lookup tool or only meant to.

The MCP Inspector, the browser-based testing interface that comes with the Python MCP SDK, keeps that record for her. It shows a history of tool calls, placed on the left side in version 1. The history makes it easy to track what has been tested and to repeat previous operations.

Ingrid can look through the history for the rent-lookup call and repeat it if she wants to see the result again. She starts the inspector with `mcp dev mcp_server.py`, which now opens version 2, so her screen may not match pictures of version 1.